To shorten a long conversation with Claude, a student building a coursework helper deletes some early messages by hand. A later message still refers to a tool, and the request now fails.

The Claude Messages API returns HTTP 400 with the error code `tool_reference_unresolved`. This code means that a tool change or an MCP tool listing references a tool or MCP server that is not defined at that position in the conversation. Position is part of the condition: what counts is whether the tool or server is defined at the point where the reference occurs.

The student finds each tool change and MCP tool listing in the request and checks that the tool or server it names is defined there. The error's `details` is a `ToolReferenceUnresolvedErrorDetails` object with `error_code: "tool_reference_unresolved"`.